For discussing a problem in the Model Context Protocol (MCP) project, rather than building its solution, seven groups are available: Tool Annotations, Security, Scientific Computing, Financial Services, Enterprise, Authorization, and Agents. Each of them is an MCP interest group, meaning it produces problem statements, use cases, recommendations and input to working groups. Authorization and Security, for instance, belong on this list and not among MCP's working groups.